A principal investigator is willing to let Claude help fetch a public drug-treatment dataset, but he wants to know where he gets a say before many gigabytes of data start arriving.

In the GEO/SRA acquisition workflow of the nextflow-development skill, from Anthropic's bio-research plugin, there are two decision points for the user. The first comes after the study summary is presented, when the user confirms the genome and the nf-core pipeline. In the workflow's GSE309891 example, that summary shows genome GRCh38 and pipeline rnaseq for a human RNA-Seq study. The second comes after the samples have been grouped by condition, such as treated versus control, when the user selects which subset of samples to download. Downloading of the FASTQ files, which hold the raw reads, follows both decisions. He would therefore approve the genome and pipeline first and then pick his samples.